Samir is building an admin dashboard in which colleagues register service tokens for Claude. Any "forbidden" reply currently shows one generic red banner, and his support queue fills with screenshots that say nothing useful.

The dashboard's backend calls the beta Claude Tag Create Bundle Credential endpoint, `POST /v1/organizations/claude_tag/bundles/{bundle_id}/credentials`, which stores a secret for an outside service on a Bundle. Five distinct error codes of this endpoint share HTTP status 403, and each arrives as the value of `error.details.error_code` in the response body:

- `api_key_scope_missing`
- `claude_tag_writes_not_enabled`
- `compliance_configuration_restricted`
- `organization_level_scoped_api_key_required`
- `remote_sessions_not_enabled`

Samir can match these exact strings and print the code in the banner, so that each report names the specific failure. He keeps a default case as well, since the endpoint can also return the Claude API's general HTTP errors.